**I'm building a little preview screen where people check their camera and mic. What does the Zoom Video SDK for Web give me for that?**

The `ZoomVideo` module has static methods suited to it, per the API reference in the Zoom plugin for Claude. `createLocalVideoTrack(id?)` returns a `LocalVideoTrack` and `createLocalAudioTrack(id?)` returns a `LocalAudioTrack`, both meant for preview, and each takes an optional `id`. To enumerate the media devices, use `getDevices(skip?)`, which returns `Promise<MediaDeviceInfo[]>`. There is also `preloadDependentAssets(path?)`, which preloads the SDK's assets and returns `void`.

```typescript
ZoomVideo.preloadDependentAssets();
const devices = await ZoomVideo.getDevices();
const videoTrack = ZoomVideo.createLocalVideoTrack();
const audioTrack = ZoomVideo.createLocalAudioTrack();
```